A credential from a language-learning app's backend was pasted into a public chat, and the button meant to cancel it has now returned an error twice. The developer is about to try a third time and call it a small leak.

With a Claude Enterprise MCP tunnel, two failed attempts to revoke a leaked token move the incident into the full compromise response, which shuts the tunnel down and replaces it. A second situation escalates the same way: the team has checked the certificate authority (CA) fingerprint of each install, and nobody can account for a CA or a token on the tunnel.

The boundary works in the other direction too. If none of the compromise cases applies (these also include exposed private keys, both token types exposed together, and suspected intruders), the leaked-token response is the right procedure.